**Prompt caching in `$.model.complete`**

`$.model.complete`, the Claude Code mods API method that sends a mod's prompt to a model, supports the Claude API's prompt caching. The API caches the prefix, meaning the start of a request, up to a cache breakpoint that the mod sets. Caching helps when every call opens with the same long static content, such as instructions or reference material. With a breakpoint at the end of that content, later calls read it from the cache and avoid the full input price for it.